To look at how a Checkly check has been doing, an agent has tools named for results, statistics, performance and assets. Results are covered by `list-check-results` and `get-check-result`. Statistics and performance are covered by `list-check-stats` and `get-check-performance-summary`. For result assets, there is `list-check-result-assets` to list them and `fetch-check-result-asset` to fetch one. All six appear in the tool list of the "Checkly" plugin in the Claude marketplace, which is Checkly's official MCP (Model Context Protocol) server, Checkly MCP.